# Worked example: trying the bold refactor first in Claude Code

Dana opens a local terminal session of Claude Code and asks Claude to restructure a payments module in one sweeping change. She commits her work to git beforehand.

**Step 1: an early redirect.** Claude begins editing a folder that Dana wanted left alone. She presses `Esc`, which halts the current turn while keeping everything done so far, and she types a narrower instruction. Had Claude started background subagents (helpers that run delegated work alongside the main conversation), she would have used their own stop shortcut in the terminal to stop them.

**Step 2: a side question.** Midway through, she wants a quick answer that is unrelated to the refactor. She asks it with `/btw`, so the conversation history does not grow.

**Step 3: undoing the attempt.** The sweeping change turns out badly. With the prompt empty, Dana presses `Esc` twice; typing `/rewind` would have done the same. The rewind menu lets her pick an earlier prompt and roll back the code, the conversation, or both. She chooses both.

**Step 4: the file that stayed changed.** One config file still shows modifications. A Bash command had rewritten it, and Claude's own file tools never edited it. Checkpoints cover only files that Claude edited with those tools in the main conversation, so this one was not restored. Dana recovers it from git, which checkpoints complement rather than replace.

**Step 5: trimming later on.** After an hour on the smaller approach, an earlier debugging exchange no longer matters. She opens the same rewind menu and has it summarize that stale part of the conversation.